A principal visiting classrooms picks up a worksheet from a desk and wants to know which academic standard it addresses without asking for the teacher's plan. Under Anthropic's `k12-lesson-differentiation` skill, the standard must be named on every tier, not only in the teacher plan. The O6 alignment check confirms that the exact `shared.standard_code` string appears in the `eyebrow` field of each of the three tier documents, in this format:

```
"[Grade] [Subject] · [standard_code]"
```

The same check spends its attention on document-specific blocks and on the prose of the plan. Content shared across documents is already guaranteed by `from_shared` blocks, so it is not the check's target. Any mismatch is to be fixed before the documents are made.